A bootcamp instructor wants a complete sample file to show students how an MCP client introduces itself to servers by hosting JSON on its own website.

That file is an OAuth Client ID Metadata Document. Model Context Protocol proposal SEP-991 (created 2025-07-07, Final and kept as a historical record, with the current specification authoritative) gives this example:

```json
{
  "client_id": "https://app.example.com/oauth/client-metadata.json",
  "client_name": "Example MCP Client",
  "client_uri": "https://app.example.com",
  "logo_uri": "https://app.example.com/logo.png",
  "redirect_uris": [
    "http://127.0.0.1:3000/callback",
    "http://localhost:3000/callback"
  ],
  "grant_types": ["authorization_code"],
  "response_types": ["code"],
  "token_endpoint_auth_method": "none"
}
```

She can point out that four of these fields are the required minimum: `client_id`, `client_name`, `redirect_uris` and `token_endpoint_auth_method`. The `client_id` must match the document's URL exactly, and "none" is the value for public clients. Both redirects here are local, and servers SHOULD display additional warnings for localhost-only clients.